A care coordinator is puzzled: her hospital has excellent heart specialists, so how could a patient there still be on a less than ideal drug regimen for a weak heart?

Anthropic's case study on Qualified Health and the University of Texas System uses heart failure to illustrate this kind of care gap. A patient may receive a new diagnosis and start therapy, but the medications and dosages may not align with the latest guidelines. A cardiology team, even at the same hospital, may know those guidelines and still be unaware of whether newly diagnosed patients are receiving guideline-directed care, even though that care improves mortality. The case study ties the gap to clinical notes, imaging reports and test results scattered across disconnected systems. Qualified Health's platform, built with Claude Sonnet 4.5, pre-screens patients and shows cardiologists those with opportunities for more optimized heart failure management.